**I want to add a few Claude Code settings for one Claude Agent SDK run only. Do I have to edit `.claude/settings.json` and then revert it?**

There's no need to edit that file. The `settings` option on the session's options object adds settings for a single session. In both TypeScript and Python, it takes either a path to a settings file or an inline JSON string. TypeScript has a third form, since it also accepts a settings object directly; in Python, use the path or the JSON string. The values you supply combine with the loaded settings files according to a precedence order.